A lawyer at a software startup has two items open. The developers sent a list of freely available libraries with various licenses and asked whether they fit the way the product ships. A contractor agreement also needs a close read on who owns the work.

Anthropic's Claude for Legal repository handles both in its `ip-legal` plugin. The OSS Compliance Checker classifies open source licenses against the user's deployment model. The IP Clause Reviewer reviews assignment, ownership, license grants, warranties and indemnities.

```
/ip-legal:oss-review
/ip-legal:ip-clause-review
```

She runs `oss-review` on the library list and `ip-clause-review` on the agreement. The plugin can be installed in Claude Cowork or Claude Code. What comes back is a draft that makes her review faster and does not replace it.